**Q: How do I make a Managed Agents environment whose tools run on my own hardware? Python preferred.**

Create an environment with the config type `self_hosted`. In the Anthropic Python SDK this goes through the beta namespace, since self-hosted sandboxes in Claude Managed Agents are in beta:

```python
client = anthropic.Anthropic()

environment = client.beta.environments.create(
    name="self-hosted", config={"type": "self_hosted"}
)
print(environment.id)
```

The Claude Console can do the same thing. Open the Environments page at `platform.claude.com/environments`, click **Create environment**, and choose **Self-hosted** under **Hosting**. Either way, the result is a work queue that a worker process on your infrastructure serves, and you'll need the environment's ID when you set up that worker.